Marta runs a two-person landscaping business and writes every client proposal in Google Docs. She pays for a Claude plan and wonders whether she can get Claude's help inside the proposal she already has open.

She can. On October 6, 2026, Anthropic announced that Claude for Google Workspace was in public beta on all paid Claude plans. It is an add-on that adds Claude to Google Docs, Sheets, and Slides, so that people can work with Claude directly in their open files. Because the beta covered every paid plan, Marta's subscription qualifies her without an Enterprise contract. To try it, she installs the add-on from the Google Workspace Marketplace, opens her proposal, and goes to Extensions > Claude > Open Claude.